**Removing an image from a Zoom Layers view**

Taking a static image off a Zoom Layers view requires the string ID that identifies it, so an app should keep the result of the call that drew the image. That ID is passed to `clearImage()`:

```javascript
await zoomSdk.clearImage({ imageId: 'id-from-drawImage' });
```

As documented in the Layers API reference of the partner-built Zoom plugin (Anthropic's knowledge-work-plugins repository), the ID arrives in the `{ imageId: string }` response of the Zoom Apps SDK's `drawImage()` method.